Suppose a draft brief claims that opposing counsel said X, Y and Z, but the single transcript page it cites backs up only Z. The drafter can give each element its own page, writing "said X (Tr. p. 10), Y (Tr. p. 12), and Z (Tr. p. 15)", or can cut the claim down to what that one page shows. Either repair satisfies the requirement that a pinpoint cite support the entire proposition, a rule set for Claude by `brief-section-drafter` in the litigation-legal plugin of Anthropic's claude-for-legal repository.